Before a given tool call, a Messages API response from Claude Sonnet 5.5 might contain no note at all, or a short comment delivered as a `"text"` block. Display code that assumes a filled thinking block ahead of every call would miss the comment and mishandle the gap. So the code should tolerate a missing note and should render text blocks as well. Both cases are normal with progress updates, Claude's status notes between tool calls, whose display setting (`thinking.display` set to `"updates"`) is in beta.